**A plugin change is in Git, but the member still has the earlier version**

A newer revision of a plugin has been synced from Git, and the member who owns the plugin is still on the previous one. A pending content scan can explain this. A Claude Platform release of January 7, 2027 allowed an update to hold until its scan while the member stayed on their existing version. The release covered Git-synced updates to member-owned plugins.